An automated pipeline for a coworking-space booking agent always fetches the newest release archive before running Helm, even when the commit only tweaks a log setting. That habit carries a risk.

The server Helm chart of self-hosted Claude Managed Agents deploys the image of its own release, unless the values set `image.tag` or `image.reference`. With neither set, `helm upgrade` from a newer archive can upgrade the servers and the database, and it does so without the backup that an upgrade calls for.

For a settings change, the pipeline should use the archive of the release that is installed. From that archive's top directory it runs the command below, adding all values files and `--set` values in current use, since Helm can drop omitted ones:

```bash
helm upgrade cma-server kubernetes/server/chart --namespace cma-server --wait
```